A Claude Tag API `409` generally means none of your requested changes were made. Two exceptions exist in this Claude Enterprise beta. First, a setup request might have set the channel up anyway, and it then returns `slack_channel_set_up_settings_conflict`. Second, on a channel shared across workspaces of an Enterprise Grid, a change to the reply mode might have taken effect despite the error. Read the channel to find out whether it did.